**Q: The TypeScript sample for Claude awaits the request. So in Python I have to set up async code too, right?**

You don't. The Claude API quickstart for Python calls `client.messages.create` on an `anthropic.Anthropic()` client as an ordinary function, with no `await`. The request goes in as three keyword arguments: `model`, `max_tokens` and `messages`.

Save this as `quickstart.py`:

```python
import anthropic

client = anthropic.Anthropic()

message = client.messages.create(
    model="claude-opus-5-6",
    max_tokens=1000,
    messages=[{"role": "user", "content": "Why is the sky blue?"}],
)

for block in message.content:
    if block.type == "text":
        print(block.text)
```

Run it with `python quickstart.py` after `pip install anthropic` and after authenticating, either through `ant auth login` or by setting `ANTHROPIC_API_KEY`. The loop prints `block.text` for every block in `message.content` whose `type` is `"text"`.